PR labels in SEP-1850, the Model Context Protocol (MCP) process proposal created on 2025-11-20, complement the status written inside each SEP file. SEPs are MCP proposals, and labels on their pull requests let people filter and search them by status with GitHub's tools, without opening any file. They also make each SEP's state visible at once in PR lists and lower friction for maintainers handling several proposals. SEP-1850 is Final and retained as a historical record.